**Q: Most of what we have is messy text, like support tickets and calls. Can Rippit turn that into something with columns? I'm new to this.**

That is what AI tables do in Rippit. Rippit is a Claude marketplace plugin that provides a data platform, and Claude can use it to create these tables. An AI table reads every record and converts unstructured text, meaning free-form writing or speech with no fixed fields, into structured columns. Tickets, calls and documents are the examples in Rippit's listing. To picture the result, take a set of lost deals in which each customer explained the decision in prose. Structuring that text could give each deal a column value for the reason the customer gave.